**The `citations_delta` delta type**

`citations_delta` is the delta type that delivers citations when a Claude Messages API response is streamed. Citations link a claim in the answer to a passage in a supplied document. These deltas travel inside `content_block_delta` events, and each contains a single citation. The client adds that citation to the `citations` list of the current `text` content block, one delta at a time.